**Activity from an ID that is not in the user list**

The Claude Compliance API's Activity Feed can return history for a `user_...` ID that matches nobody in an organization's current user listing. Removal from the organization produces this result. Historical activity stays available for the full retention window under the unchanged ID, which the feed's `actor_ids[]` filter accepts. The roster, by contrast, comes from List organization users, which covers active members only and drops removed users right away.